**Checking what still runs from the preinstalled Claude Desktop SSH folder**

*Cleaning up old remote server and Claude Code versions on a Linux SSH host. How do I tell what's in use?*

Run this command on the host as root:

```bash
ls -l /proc/[0-9]*/exe 2>/dev/null | grep /usr/libexec/claude-desktop-ssh/
```

It lists the processes that still run from `/usr/libexec/claude-desktop-ssh`, the folder that holds the programs preinstalled for Claude Desktop SSH remote sessions. If an old version's files show up in the output, keep that version. A result with no old files settles only half the question, because you also need every Claude Desktop device to have updated before you remove old versions.